`claude --sandbox` is the command that Anthropic's October 8, 2025 article, "Beyond permission prompts: making Claude Code more secure and autonomous", gave for getting started with Claude Code's sandboxed bash tool:

```
claude --sandbox
```

The article pointed readers to Anthropic's docs for how to configure this sandbox. For the second feature it introduced, Claude Code on the web, it told users to go to claude.com/code.